**Is a cache refresh billed like a write?**

*I'm new to prompt caching and modeling costs for Claude Mythos 5.2.*

No, a refresh is billed as a read. On Claude Mythos 5.2 and Claude Fable 5.2, cache hits and cache refreshes both count as cache reads, priced at $0.20 USD per million tokens. That is 0.025 times the $8 base input price. Reading 200,000 cached tokens costs $0.04.

Claude Fable 5.1 and Claude Mythos 5.1 apply the same 0.025 multiplier to their own base input price. The price of a cache read differs by model, so don't reuse $0.20 or 0.025 for other Claude models without checking.